**Lab exercise: the first request of a Claude stock-checking agent**

Goal: get `claude-opus-5-6` to reason about a shop question and ask for a record. This lab follows the opening step of Anthropic's tutorial "Build an agent that thinks across tool calls". The finished agent answers questions about a shop's stock through a single tool, reasons between its calls, and carries that reasoning into later turns. Before you begin, you need the SDK for your language (Python here) and a credential for the Claude API.

**Step 1: describe the tool.** In Python, a tool definition is a `ToolParam` dict with three keys: `name`, `description` and `input_schema`. Imports are omitted below.

```python
client = anthropic.Anthropic()

get_record: ToolParam = {
    "name": "get_record",
    "description": "Get a product or supplier record by ID.",
    "input_schema": {
        "type": "object",
        "properties": {"id": {"type": "string"}},
        "required": ["id"],
    },
}
```

**Step 2: write the system prompt.** It asks Claude to stop and reflect before acting.

```python
SYSTEM = (
    "After each tool result, reflect on what it shows and "
    "plan your next step before you act."
)
```

**Step 3: send the question.** Adaptive thinking and the tool travel in the same call, one in `thinking` and the other in the `tools` list.

```python
messages = [{"role": "user",
             "content": "Will product MUG-7 sell out before a reorder lands?"}]

response = client.messages.create(
    model="claude-opus-5-6",
    max_tokens=16000,
    thinking={"type": "adaptive", "display": "summarized"},
    system=SYSTEM,
    tools=[get_record],
    messages=messages,
)
```

**Check your understanding.** Why is `display` set to `"summarized"`? That value gives the thinking blocks in the response text, so your program has something to print when it shows Claude's reasoning. The shop records used later in the tutorial are made up.